**Q: My understanding is that I give Claude a set of tools, ask for something in ordinary language, and Claude works out which tool fits. Do I have that right?**

Yes. That matches how Anthropic described tool use for the Claude 3 models on May 30, 2024. The developer first defines a toolset, meaning the tools that are available to Claude, and then specifies the request in natural language. Claude selects the appropriate tool to fulfill the task. The last step carries a condition: Claude executes the corresponding action when appropriate. One of Anthropic's examples was turning a simple command such as "cancel subscription" into a structured API call.